Hunting through the list of tools, a developer at a catering company can't find the custom menu-costing skill that his organization keeps in its library. He is in the wrong field. The Claude Console's builder for Claude Managed Agents, in beta on every model, treats Tools and Skills as two separate parts of an agent definition. Tools extends the agent's capabilities with a pre-built agent toolset and with MCP tools; the remote MCP servers themselves are added by URL in their own field. Skills is where he attaches skills from the organization's library, either Anthropic skills or custom ones. So the menu-costing skill goes in through Skills, and the pre-built toolset through Tools. While he sets both, Console shows the equivalent API request, which he can copy into his code once he is satisfied.